# Questions and answers: signing in, monitoring usage and reaching a Claude Code session

**How do I sign in to Claude Code with API billing?**
Add the `--console` flag to the login command:

```bash
claude auth login --console
```

The flag authenticates with Anthropic Console, which is the API billing route. It was added in Claude Code 2.1.79 on March 18, 2026.

**Can my status line show how much of my Claude.ai rate limit is used?**
Yes. Version 2.1.80 (March 19, 2026) gave statusline scripts, the scripts that render the status line, a field named `rate_limits`. It describes Claude.ai rate limit usage over two windows, one of 5 hours and one of 7 days, with `used_percentage` and `resets_at` values.

**I started work in VS Code. Is there a way to carry on from my phone?**
The VS Code extension received `/remote-control` in 2.1.79 (March 18, 2026). The command bridges your session to claude.ai/code, where you can continue it from a phone or a browser.

**What lets an MCP server send a message into my session?**
That is the job of the `--channels` flag. An MCP server is an outside program connected through the Model Context Protocol, and 2.1.80 let such servers push messages into a session. The flag shipped as a research preview.

**Are `--channels` and `/remote-control` interchangeable?**
No. `/remote-control` in VS Code lets a person continue a session from another device, while `--channels` lets MCP servers push messages into the session.